**Checking a command before the shell runs it**

An application that already isolates the session for Claude's bash tool, for example in a container or virtual machine, should also validate each command ahead of execution. One option is to list what is forbidden, but such a blocklist lets through every command its author didn't foresee. The recommended option lists what is permitted, such as `ls`, `cat` and `grep`, and rejects the rest. That approach is called an allowlist.